Reasoning on most requests that benefit from it, with real depth on the complex ones, is what a developer gets from Claude's adaptive thinking at effort `high`. A task that involves extended exploration can go one step further, to a level that starts thinking sooner and digs deeper: `xhigh`. For the greatest readiness and depth available on Claude Platform, with the request's `max_tokens` as the sole bound on how long the thinking runs, the effort level is `max`.